A consultant advising a project-management software vendor is asked whether similar companies have already placed agents inside the tools where teams track their work. He needs named examples for his briefing.

Anthropic gives two among the customers shipping agents in production on Claude Managed Agents, its suite of composable APIs for building and deploying production-grade agents. According to Anthropic, Asana built AI Teammates that pick up tasks inside projects. Atlassian put developer agents into Jira workflows.

In both cases the agents operate within the vendor's own product: Asana's AI Teammates inside projects, and Atlassian's developer agents inside Jira workflows. Anthropic names them alongside Notion, Rakuten, and Sentry.